The `customer-inquiry-intake` skill in Anthropic's Claude for Manufacturing plugin tells Claude to report each violated manufacturing constraint specifically and never as a general fail. Its example reads: "True position of 0.0005 in on the 4x mounting holes is below this plant's demonstrated capability on 3-axis milling, which is 0.002 in. Everything else on this line — 6061-T6, the envelope, clear anodize — is within profile." An estimator can act on such a statement, judging whether another machine can hold the requirement, whether the customer will accept a deviation, or whether this is the reason to decline.